anthropics/claude-code-playground, the GitHub repository of Claude Code setups, skills and demos maintained by Anthropic's DevRel team, is licensed under the Apache License, Version 2.0, and its README points to the `LICENSE` file. Individual entries may include third-party components under their own licenses. Those components are noted in the entry.